Project tags and the `claude_project_id` dimension have an access requirement in Claude's Usage and Cost Analytics API, which is in beta. Only Claude Enterprise organizations with access to project tags can group or filter by them; for anyone else the request returns a `400` error. Keys created for a parent organization follow a separate set of rules. A request that includes chat and session tags is subject to the same rules as project tags.